A journal editor received a manuscript with a long reference list. Several entries lacked identifiers, and two titles looked suspicious, as if no such paper existed.

The OpenAlex listing on the Claude marketplace describes a way to check this. OpenAlex is a free, open index of more than 250 million scholarly works. According to the listing, a user with the OpenAlex connector can paste a bibliography into Claude and have every reference checked against that index. DOIs, the identifiers attached to published works, are filled in, and fabricated citations are flagged. The editor can copy the manuscript's whole reference list into the conversation, ask for it to be checked, and go back to the author with the completed DOIs and the flagged entries.